A backend engineer at a catering firm needs Claude to convert emailed orders into JSON that his scheduler can read. He spent a paragraph describing field names and nesting in prose, and even he finds the paragraph hard to follow.

One-shot or multi-shot prompting, which means adding sample input/output pairs to the prompt, fits this job. Examples are particularly useful in three situations: capturing corner cases or edge scenarios, defining complex output formats such as specific JSON structures, and showing Claude exactly what "good" output looks like. His need is the second:

```
<sample_input>
Lunch for 12 on Friday, two vegetarians.
</sample_input>
<ideal_output>
{"meal": "lunch", "day": "Friday", "guests": {"total": 12, "vegetarian": 2}}
</ideal_output>
```

He can cover the first situation too by adding a second pair for an unusual order, such as an email that gives no head count.